Before returning a loaner Windows machine to the IT desk, a contractor types `/logout` in Claude Code. He expects a plain goodbye and gets this:

```text
Your account or API key may still be in the config file. Run claude auth logout.
```

Claude Code did sign that process out. What it couldn't confirm is that `~/.claude.json` no longer holds his account, either because the save didn't land or because the file couldn't be read back for checking. If a Console login created an API key on Linux or Windows, that key may still be in the file as well. The same message can follow `claude auth logout`.

He doesn't need to open the file by hand. Running the command in his shell makes Claude Code try the save again:

```bash
claude auth logout
```